`Downloadable` is a boolean field on each file that the Anthropic Go SDK lists for a Claude Managed Agents session (a beta feature). It tells the program whether the file's content can be fetched. When it is false, a download attempt fails with a 400 error, so a download loop tests the field first and moves on to the next file. Here `files` is the iterator returned by `client.Beta.Files.ListAutoPaging`:

```go
for files.Next() {
    f := files.Current()
    if !f.Downloadable {
        continue
    }
    // download f.ID here
}
```